# Worked example: predicting a local session list in the Compliance API

A user in a Claude Enterprise organization that has the Compliance API enabled is signed in with their Enterprise account, and zero data retention is not in effect. During one day they hold six conversations. Which appear at `/v1/compliance/apps/sessions/local`, the list of sessions on users' machines, and under which `product_surface` (the value that identifies the product)?

| Activity | `product_surface` |
| --- | --- |
| Cowork in Claude Desktop, on the laptop | `cowork` |
| Claude Code in an IDE extension, on the laptop | `claude_code` |
| Claude Science desktop app (beta coverage) | `claude_science` |
| Claude in Chrome's classic side panel (beta coverage) | `claude_in_chrome` |
| Claude for Microsoft 365 add-in in the Word web app | `office_agents/word` |
| Claude add-in for Google Sheets (beta coverage) | `office_agents/google_sheets` |

All six are local sessions. Claude Code would also report `claude_code` from the terminal or Claude Desktop. Excel, PowerPoint, and Outlook would give `office_agents/excel`, `office_agents/powerpoint`, and `office_agents/outlook`, while Google Docs and Slides would give `office_agents/google_docs` and `office_agents/google_slides`. A value of plain `office_agents` leaves the app unknown and could stem from Microsoft 365 or a Google add-in.

The Chrome row holds because this user worked in the classic side panel; scheduled shortcuts on the user's machine behave the same way. In general, a Claude in Chrome conversation may surface as a local session, a remote session, or a chat.

Now change one condition: the organization has HIPAA readiness enabled. The list shrinks to two entries, `cowork` and `claude_code`, because local sessions from other products are not returned there. Captured session content is stored for 30 days.